Nothing gets switched off or enrolled until Anthropic has approved the application. A company that serves Claude to end customers on Amazon Bedrock applies first and waits. After approval it disables Enterprise Frontier Safeguards (EFS) and Enterprise Data Controls for its AWS account, knowing that any zero data retention on that account could end as well. Only then does it enroll as an EFS platform, using `us-east-1` as in every `aws bedrock` trusted access program command along the way:

```bash
aws bedrock put-trusted-access-program-account-enrollment \
  --program-identifier anthropic-efs-platform \
  --opt-in enabled \
  --region us-east-1
```